Ingrid, a bioinformatician, draws heatmaps inside Claude Code. Two full-size maps display, and adding a third makes the entire panel vanish.

Her panel is a mod's tree, the elements that a `ui.render` hook returns. A tree over any of these limits isn't drawn:

- 32 nesting levels below the root element.
- 20,000 elements and text children.
- 262,144 `Raster` cells, counting each `Raster`'s `columns` times its `rows`.
- 2 MiB of PNG or RGBA bytes across all `Image`s.

Two `Raster`s of 512 by 256 use exactly 262,144 cells, so a third goes over. Ingrid should make the maps smaller or show fewer at once. Spreading them over the rows stacked above the prompt does not help, because elements, `Raster` cells, and `Image` bytes add up across those rows against the one-tree limits.